Claude Haiku 5.5 needs different handling of late results in async tools on the Claude Messages API. A late result is a `tool_result` block sent for a call that was answered earlier with `status: "running"`. This model disregards a late result more often when the user's text shares the message with it. When both a result and a user message are ready after Claude ended its turn, the application should send the result in a request of its own, get Claude's response, and then send the user's text.